Noncurrent versions keep review files readable in an Enterprise Frontier Safeguards (EFS) bucket after those files expire, are replaced or are deleted. Such a version stays for the number of days in `ReviewExpiryDays`, the review file lifetime parameter, counted a second time. Summaries are the exception, with a limit of 3 days. This lets a customer read a case's earlier versions. Removing a file immediately takes deleting every one of its versions.